Judging whether a keyword is worth pursuing involves rating demand as high, medium or low and competitiveness as easy, moderate or hard. It also involves separating high-intent terms linked directly to the product or service (primary keywords) from supporting terms and variations (secondary keywords), spotting specific lower-competition phrases with clear intent (long-tail opportunities), and collecting "how to", "what is" and "why does" queries that mirror People Also Ask results. This assessment is defined in the `/seo-audit` skill of the Marketing plugin in Anthropic's anthropics/knowledge-work-plugins repository.